**Questions and Answers: Insights and Trade-offs in the learning-output-style Plugin**

*What are "insights" in this plugin?*
Anthropic's learning-output-style plugin gives Claude instructions for two modes. Learning Mode requests meaningful code contributions from the user at decision points. Explanatory Mode provides insights, which are educational notes on implementation choices and codebase patterns.

*What does an insight look like?*
The plugin specifies a fixed block. A header line beginning with `★ Insight` opens it, 2-3 key educational points about the codebase or implementation follow, and a horizontal rule line closes it:

```
`★ Insight ─────────────────────────────────────`
[2-3 key educational points about the codebase or implementation]
`─────────────────────────────────────────────────`
```

*Do insights teach general programming?*
That is not their focus. They favor codebase-specific details over general programming concepts. Their subjects are the implementation choices specific to the user's codebase, the patterns and conventions in the user's code, and trade-offs and design decisions.

*What kind of trade-off does the plugin have in mind?*
The README offers a made-up example of a contribution request in which Claude has set up authentication middleware and asks the user to implement `handleSessionTimeout()` in `auth/middleware.ts`. Claude presents the choice as security against UX (user experience). Sessions that auto-extend on activity improve UX but may stay open longer. Hard timeouts are more secure but might frustrate active users. The user then writes the approach that they prefer.